**When Claude Code shows `Workspace not trusted` and when it shows the trust dialog**

The `Workspace not trusted` error for Claude Code background sessions appears only where no workspace trust dialog can be displayed. Examples are a command run in a script, or restarting a session from a directory other than its own. Running the same command from a terminal in the session's own directory behaves differently: Claude Code shows the trust dialog and starts the background session once you accept.